**Recognizing a user's message in a Bedrock session stream**

Many kinds of events flow through the stream of a Claude Managed Agents session on Amazon Bedrock. Anthropic's sample 200 response for Stream Events, the beta endpoint behind that stream, shows one that records a message from the user. Its identifier, prefixed `sevt_`, sits in `id`; the message body is in `content`; the sender is described in `sent_by`; and `processed_at` gives a time such as `2026-03-15T10:00:00Z`. The field that labels the event as a user message is `type`, set to `user.message`. Its three string-valued fields are:

```json
"id": "sevt_011CZkZGPp1iBcp4kaQSihUm",
"type": "user.message",
"processed_at": "2026-03-15T10:00:00Z"
```